**Can I change a molecule by drawing on it in Claude? And does that work in a chat a colleague shared with me?**

Yes to both, on a computer with Claude Science added, but the last step differs.

Start by asking Claude for a molecule file. Open it and select **Edit** to draw. In an ordinary chat, finish by selecting **Done**, then **Save**, which has Claude save your edit.

In a shared chat, selecting **Done** adds your drawing to your message. You then ask Claude to save it. So in your colleague's chat, **Done** alone doesn't store the edited molecule, and your request to Claude takes the place of selecting **Save**.